**Q: Claude Code caps a session at 20 subagents running at once, correct? I need more for a big refactor.**

The 20 figure is out of date. Claude Code 2.1.349 (December 16, 2026) raised the default limit on subagents running at once in a session from 20 to 64. There is one exception: with 4 GB of memory or less, the new default was 32. If neither default suits you, the environment variable `CLAUDE_CODE_MAX_CONCURRENT_SUBAGENTS` sets a different limit. For example, this picks a limit of 40:

```bash
export CLAUDE_CODE_MAX_CONCURRENT_SUBAGENTS=40
```

Run `claude --version` first, since updating to 2.1.349 or later may already give you enough room.